Tokens from Lena's build system are being turned away by Anthropic, and she suspects that the issuer address inside the tokens differs slightly from the one that was registered. She needs to see what is on record.

In the Anthropic Terraform provider, the `anthropic_federation_issuers` data source gives three identifying attributes for each item. `id` is the tagged ID of the federation issuer. `name` is a slug identifier chosen by an admin. `issuer_url` is the `iss` claim value, and incoming JWTs (JSON Web Tokens) must match it exactly.

```hcl
data "anthropic_federation_issuers" "all" {}

output "issuer_urls" {
  value = { for i in data.anthropic_federation_issuers.all.items : i.id => i.issuer_url }
}
```

Lena can find her issuer by `name` or `id`, then compare `issuer_url` with the `iss` claim in one of her tokens, character by character, since a near match is not enough.